Adding the memory tool to a Claude API request in Java takes one builder call and no beta endpoint. Because the feature is non-beta, the Java SDK path is `client.messages()`, and the class is imported from `com.anthropic.models.messages`.

```java
import com.anthropic.models.messages.MemoryTool20250818;

// on the MessageCreateParams builder
.addTool(MemoryTool20250818.builder().build())
```

The class name to remember, with its version suffix, is `MemoryTool20250818`.